**I'm a recruiter and not technical at all. If I add the Manatal plugin to Claude, will I have to learn some special command syntax to get anything done?**

No. The Manatal plugin for Claude is meant to be used in plain language. Its marketplace listing names three kinds of work you can do that way: searching for and adding candidates, creating and reviewing jobs, and matching candidates to open roles. You could ask Claude in an ordinary sentence to add a new candidate or to review a job, for example. The plugin does list tools with technical names such as `create_candidate` and `create_job`, but the listing says these tasks are done "all in plain language."